**Why worker requests are missing from the session feed**

A developer who tallies per-request usage from the session-level event feed of a multiagent Managed Agents run (beta API) will count only the orchestrator's model calls. The session feed includes `span.model_request_end` events from the primary thread alone. Each worker thread has its own event feed, and its request-by-request detail lives there. When totals are enough, the cumulative `usage` on each thread already covers the workers without reading any events.